**Postmortem: a coding agent on Claude Sonnet 5.5 that broke after every deploy**

*Symptom.* In this illustrative incident, long sessions returned 400s right after each restart. Claude Sonnet 5.5 uses preserved thinking: the API verifies each replayed `thinking` block against the conversation that produced it, and this team ran the check with the `"error"` setting, so mismatches failed the request.

*Cause.* The agent compacted on the client, kept recent turns verbatim and stripped their thinking in memory only. The database still held the blocks. On restart the transcript was rebuilt with them restored. A removed block must stay out, because returning it invalidates the thinking generated during its absence.

*Fix 1.* The strip now depends only on stored data. A recorded boundary marker decides it, so identical bytes go out on every request and after restarts:

```python
def outgoing(stored, boundary):
    out = []
    for i, m in enumerate(stored):
        if i < boundary and m["role"] == "assistant":
            m = {**m, "content": [
                b for b in m["content"]
                if b["type"] not in ("thinking", "redacted_thinking")
            ]}
        out.append(m)
    return out
```

*Fix 2.* The 400 handler had retried with thinking stripped but saved nothing, so the next request resent the refused blocks. It now persists the strip. The usual retry removes thinking from the rejected block to the end. This agent's histories contain `role: "system"` messages, and for those (as for histories with two consecutive same-role messages) every thinking block has to go.

*Fix 3.* Compaction events are now labelled in the logs as the only sanctioned point at which the conversation prefix changes, so any other change shows up as a defect.